Before copying streaming logic into a Claude API client that calls Claude Haiku 5.5 or Claude Fable 5.2 with a schema, check which models the guidance was written for. Two references don't describe these models, nor Claude Mythos Preview or anything else versioned 5.5 or lower, because they cover later models only. One is the page titled Streaming structured outputs. The other is Streaming strict tool calls, found within Strict tool use, the feature enabled with `strict: true` on a tool.